After checking weather, tide and berth data through several tools, a marina-scheduling agent on the Claude API ends each run with a few paragraphs of recap. The developer's code hunts through that text with regular expressions for a berth number and an arrival time, and prompt pleas for brevity have only trimmed the recap.

For an agent, the tightest output shape is a tool that the model calls to submit its final answer, where the tool's schema is the output. The developer defines one such tool with fields for the berth and the arrival time, and the application reads the result from the call's input. This helps latency because the model writes output tokens one at a time, and recap it doesn't write comes off the time to finish. A shape can leave out content the task needs, so the change is validated on the eval, the agent's quality test set.